A company logo uploaded to Claude serves as a brand asset for a presentation deck. Claude extracts the brand colors from the image and uses them so that the slides stay consistent with the company's visual identity. The prompt can point to it directly, for example by asking Claude to use "our brand colors from the logo I'm uploading." A JPEG file is one example of a logo upload.